No reconciliation logic is needed when a Claude Managed Agents tool-use event reports a server-evaluated call. Under the `auto` permission policy, the outcome appears as a string at the top of the event and again inside the `evaluation` object, and the two always match. A client can therefore branch on the top-level `evaluated_permission` and get the same answer that `evaluation.evaluated_permission.type` would give. The nested object is still where the `reason_code` for `ask` and `deny` outcomes lives.